**Q: I'm building a three-segment video with the QuickDesign skill, and each segment needs its own edited reference image. Wouldn't it be the skill's way to generate all three edits at once and let me review them together?**

The skill says the opposite. For multi-segment pipelines, the QuickDesign skill in anthropics/claude-plugins-community tells Claude to pause at each segment's banana edit, the Nano Banana image edit that serves as the reference for a Seedance video segment. It rules out firing all the edits in parallel and presenting three references at once.

The prescribed order is sequential. Claude generates one edit, shows it, gets your approval, renders Seedance for that segment, and only then moves to the next segment's banana edit.